The `location` field is a required enum on each containment entry in the NCR (nonconformance report) contract of the claude-for-manufacturing plugin. It says where a group of suspect parts physically sits, and it accepts exactly five values:

- `wip_at_machine`
- `finished_goods`
- `in_transit`
- `at_customer`
- `installed_at_customer`

The contract requires an NCR to address all five of these location types, using a zero quantity where that applies.